`--build-arg IMAGE=` points the build at the published Claude Enterprise MCP tunnel image, by the digest that you verified, when you add a forward proxy's certificate authority (CA) to it. Run this from the directory with the Dockerfile and certificate:

```bash
docker build --platform linux/amd64 --build-arg IMAGE=us-docker.pkg.dev/anthropic-public-registry/images/tunnel-gateway@<gateway-digest> \
  -t registry.example.corp/tunnel-gateway:<chart-version>-1 . &&
  docker push registry.example.corp/tunnel-gateway:<chart-version>-1
```

Swap `linux/amd64` for your nodes' or host's platform and `registry.example.corp` for your registry. Every build gets a new tag. `tunnel-client` is built the same way, if your inspection choice needs it.